**Q: I read through Claude's changes as we go anyway, so approving each file edit feels redundant. Can Claude Code just make the edits?**

Yes, switch to the `acceptEdits` permission mode. A permission mode sets what Claude can do without asking, and `acceptEdits` is best for iterating on code that you're reviewing.

On your computer, `acceptEdits` lets three kinds of action run without a prompt:

- Reads
- File edits
- Common filesystem commands such as `mkdir`, `touch`, `mv`, and `cp`

Keep in mind that this covers more than editing text, since Claude can also create directories and move or copy files unprompted. Writes to protected paths follow the mode's own rule. You can change modes mid-session with Shift+Tab in the CLI, the mode indicator in VS Code, or the mode selector in Desktop.